A karaoke-app team generates song trivia through the Claude API and is moving part of that traffic to Claude in Microsoft Foundry. They assume that the network restriction already set in the Claude Console will follow the workload.

It won't. The Claude Platform IP allowlist (beta) accepts covered requests only from an organization's trusted IP ranges, but it doesn't apply to any of these:

- Claude in Amazon Bedrock
- Claude Platform on AWS
- Claude Models on Google Cloud
- Claude in Microsoft Foundry

The trivia calls that stay on covered Claude API endpoints, such as Messages, are still checked against the list. The calls that move to Microsoft Foundry get no protection from it. Claude Platform on AWS deserves attention too: despite the similar name, it is also outside the allowlist.